Legal AI was one of the uses Anthropic named in August 2023 for Claude 2 on Amazon Bedrock, a fully managed service that offers foundation models through an API. Anthropic said the model would help power the legal AI capabilities of a company it called a leading global provider of information and analytics, with customers in more than 150 countries in law firm, corporate, government and academic markets and a commitment to developing AI solutions responsibly, with human oversight. That company was LexisNexis Legal & Professional.